# Design note: who asks and who decides in a Cowork project with the project coordinator

**Scope.** This note covers organizations that deploy Claude Desktop with their own model provider and have turned on the project coordinator. In these projects the user talks with Claude in the project's chat, and Claude in that chat starts threads and writes to them.

**Choices.** Claude can present a decision as a card in the project. The user selects an option or replies in the chat, and whichever answer comes first counts. An open card doesn't halt everything, because work that doesn't depend on the answer goes on.

**Questions from threads.** A thread may ask something in its reply. The user can answer in the project's chat, and Claude passes the answer to the thread. When Claude has nothing to add, a line below the answer shows which thread is at work on it.

**Continuing after a report.** Once a thread reports, Claude in the project's chat can start the next thread or write to an existing one without asking first. The exception is an organization that has turned off Auto mode, where Claude does ask. This is separate from the steps inside a thread, which each thread asks about as its permission mode says.

**Settings.** The user can ask Claude in the project's chat to change the project's instructions, or the model that new threads start with. A model change also switches the open threads that follow that model. Unless Auto mode is on, Claude shows each change and saves it only after the user allows it.